**A scope that MCP servers should leave out**

Refresh tokens are not something a protected resource requires, and that shapes what a Model Context Protocol (MCP) server advertises. When the server fills in `scopes_supported` in its Protected Resource Metadata (RFC 9728) or sets the scope of a `WWW-Authenticate` challenge, one value is meant to stay out. MCP authorization version 2026-07-28, covering HTTP-based transports, states this at SHOULD NOT strength, and the value to exclude from both locations is `offline_access`.